Does the cloud account where you use Claude already have zero data retention (ZDR), or a data retention exemption? Do you offer ZDR to your end customers? A yes to any of these means you hold off on making it a linked cloud account, which is an account that you've proved to Anthropic you administer. Setup begins with a check for reasons to wait, and in these three cases the move before linking is to contact your Anthropic account team.